A `model_id_overrides` entry can map a model ID to itself. On a self-hosted Claude Managed Agents server with `inference.provider` set to `vertex` (Claude Models on Google Cloud) or `foundry` (Microsoft Foundry), a model newer than the server's release must appear in this setting. If your cloud account uses the Claude API ID for that model, the entry has the same ID on both sides of the mapping.